The revocation endpoint `https://auth.claude.com/v1/oauth/revoke` lets an app unlink a user in the Sign in with Claude beta. The app POSTs JSON with the user's newest refresh token as `token`, its `client_id`, and client authentication. This Python example uses `httpx` and a client assertion. On failure it raises only the status and `error` code, keeping the response body out of logs.

```python
import os
from pathlib import Path

import httpx

assertion_file = Path(os.environ["CLIENT_ASSERTION_FILE"])

response = httpx.post(
    "https://auth.claude.com/v1/oauth/revoke",
    json={
        "token": os.environ["USER_REFRESH_TOKEN"],
        "client_id": "clid_01ABcDeFgHiJkLmNoPqRsTuV",
        "client_assertion_type": "urn:ietf:params:oauth:client-assertion-type:jwt-bearer",
        "client_assertion": assertion_file.read_text().strip(),
    },
    timeout=10,
)
if not response.is_success:
    try:
        error = response.json().get("error")
    except ValueError:
        error = None
    code = error if isinstance(error, str) else ""
    raise RuntimeError(f"Revoke failed: {response.status_code} {code}")
```